# Four habits from ordinary tool loops that break with async tools

Async tools on the Claude Messages API allow a first `tool_result` with `"status": "running"` and a final one later. Several shortcuts that work in a blocking tool loop stop being safe. The corrections describe Anthropic's Python example.

**"No `tool_use` block means we're done."** A call may still be running. The example stores the response, waits up to its idle limit for a call to finish and sends the late results in the next request. It returns only if none arrives.

**"Append every response as soon as it arrives."** Timing matters, and some responses don't belong in `messages`. One with tool calls is appended after the hold (the period of leaving a `wait` call unanswered), so an error during the hold can't strand an unanswered call. An empty response is skipped. So is one whose `stop_reason` isn't `tool_use` or `end_turn`: `max_tokens`, for instance, can truncate a tool call, and the example loop ends there.

**"New results always go in a new message."** After a skipped response, they join the previous `user` message:

```python
if last_results:
    messages.pop()
for result in results:
    last_results[result["tool_use_id"]] = result
messages.append({"role": "user", "content": list(last_results.values())})
```

`last_results` is cleared whenever a response is stored. Overwriting by id is right for a final result that follows a first running result. Sending progress updates calls for other rules.

**"On exit, just quit."** Whether the loop ends normally or by error, finished calls need their real results. Unfinished ones need `"status": "failed"` and text naming the work, such as "api: This tool call was stopped before it finished. Its outcome is unknown." The example adds these in `finally` and sends no request, because they serve a later resend of the conversation. Save `messages` in that block, even on failure.